To reach a Slack channel's settings while working with Claude Tag, look beneath any reply Claude has posted in that channel. Every one of Claude's replies carries an option there that leads to the channel's settings. That option is labeled Configure, and it is part of how Claude Tag presents Claude as a member of the Slack workspace.